**Building the URL that archives a Bedrock session**

Two values are needed to assemble the address for archiving a Managed Agents session on Amazon Bedrock: the AWS region and the session's ID. The ID goes into the path `/anthropic/v1/sessions/$SESSION_ID/archive`, and the region goes into the hostname, directly after `bedrock.`. A POST to the result invokes the beta Archive Session endpoint of the Claude API:

```
https://bedrock.$AWS_REGION.amazonaws.com/anthropic/v1/sessions/$SESSION_ID/archive
```

The base of that URL is the regional Bedrock host, `https://bedrock.$AWS_REGION.amazonaws.com`.